**Decision Guide: Which Letter Does the Deal Need?**

Determining the letter type is the first of five workflow steps in the process-letter skill, which is part of the Investment Banking plugin in Anthropic's anthropics/financial-services repository. The skill distinguishes four letters for a sell-side M&A process.

**Are you sending the teaser or the Confidential Information Memorandum (CIM)?** The initial process letter accompanies it and outlines the process and the requirements for an indication of interest (IOI).

**Do buyers need the specific requirements for first-round indications?** Choose the IOI instructions. The second workflow step covers drafting both of these letters.

**Are buyers to submit binding offers after diligence?** The second round or final bid letter gives those instructions, and it is the subject of the third step.

**Is management presenting to buyers in person?** Use the management meeting invitation, handled in the fourth step. It states the date, time, location or video link and duration, who presents for the company and who from the buyer should attend, the agenda and the ground rules. It also lists the materials to be distributed (presentation deck, data room access) and explains how to submit more questions afterward.

The fifth step produces the output.

A request reaches the skill through its trigger phrases: "process letter", "bid instructions", "IOI letter", "bid procedures", "final round letter" or "management meeting invite". The plugin's `/process-letter [deal]` command also handles bid instructions and process correspondence.